# Test plan: credential failures in a Compliance API client

These cases check that a client for the Claude Compliance API handles credential errors correctly. Each row names a setup and the response the platform gives. Assertions should use the HTTP status and `error.type`, which are part of the API contract, since message text might be reworded.

| Case | Setup | Expected response |
| --- | --- | --- |
| 1 | `GET /v1/compliance/activities` with no key | 404 (Request not authenticated) |
| 2 | Same call with a key that is neither `sk-ant-api01-...` nor `sk-ant-admin01-...` | 404 (Request not authenticated) |
| 3 | Same call with a Console Admin API key past its expiration date | 401, `authentication_error` |
| 4 | Same call with a key holding only `read:compliance_user_data` | 403, `permission_error` |
| 5 | A roles or groups endpoint with the key from case 4 | 403, `permission_error` |
| 6 | Safety Cases request with a Console Admin API key created before that API was available to the organization | 403 |

**Cases 1 and 2.** Do not reuse these expectations for the organization settings or Security posture endpoints, which are excluded from the 404 rule.

**Case 3.** A Compliance Access Key cannot serve as the fixture, because those keys are created without an expiration date.

**Cases 4 and 5.** The user-data scope alone opens neither the Activity Feed nor organization data. Case 4 returns this message:

```text
Missing required scopes. Got: ['read:compliance_user_data'] Needed one of: ['read:compliance_activities', 'read:org_audit']
```

Case 5 returns the same form of message with `read:compliance_org_data` in place of `read:compliance_activities`.

**Case 6.** The passing counterpart uses a Console Admin API key created while the Safety Cases API is available to the organization. Keep flagged-message reads out of this case, because a 403 there can have other causes and messages.